The inputs sign-off and the grading-method sign-off are the two fixed pauses in `/claude-api build-eval`, the `claude-api` skill's workflow for building an eval of a Claude app. At each one, Claude states what it proposes, asks for approval and waits for a clear yes before building on it. The rest of the workflow is guidance, and Claude adapts it freely to the user's situation.